A newsletter drafting service uses Managed Agents and sends each finished draft to an editor's queue. Its code forwards a draft whenever the session goes idle with `stop_reason.type` equal to `"end_turn"`. One morning an editor finds a fragment in the queue, from a turn that had been refused.

The check was too narrow. In Managed Agents, `stop_reason.type` on the `session.status_idle` event can be `"end_turn"` even when a safety classifier refused the turn, so looking at that field alone can miss a refusal. The service should also read `stop_details.type` on the same event. If either `stop_details.type` or `stop_reason.type` is `"refusal"`, the turn was refused and the draft should stay out of the queue. Streaming refusals, as these stops are called, are always on in Managed Agents, where support is in beta on the Claude API and Claude Platform on AWS.